Before planning to keep a Claude prompt cache warm, check four things in the request body: a forced tool choice, structured outputs, `thinking.type: "enabled"`, and a top-level `compaction` parameter. The first three mean the workload should purchase the 1-hour duration. The fourth means that this particular call, a compaction-on-demand request, is not one to replay. Claude Fable 5.2 and Claude Fable 5.1 running their default adaptive thinking raise no problem. All four items make the Messages API reject a `max_tokens: 0` request.